**The intended scope of `tool_definition`**

`tool_definition` lets a `tool_addition` block carry a complete tool inside a `role: "system"` message on the Claude Messages API (beta, header `inline-tools-2026-09-15`). It is meant for two cases only: tools that are unknown when the first request goes out, and tools whose definition changes later in the conversation. Every other tool belongs in the top-level `tools` array. If a known tool should stay unavailable for a while, declare it there with `defer_loading: true` and surface it afterward with a `tool_addition` block that refers to it by name.